After carefully checking the background research on a company, a senior analyst wonders whether it will be rewritten or condensed when the final report is put together, which would mean checking it all again. Under the initiating-coverage skill in Anthropic's financial-services repository, it is meant to carry over unchanged. The Task 5 (Report Assembly) instructions tell Claude to copy all 6,000-8,000 words from Task 1, the company research document also called the "Company 101" content, into the report verbatim. That material is expected to make up 40-50% of the report. She can therefore compare the company portion of the finished .docx against the Task 1 document and expect the instructions to have called for the same words, in full.